**Q: If `npm run build` passes, my MCP server is done testing as far as mcp-builder is concerned, right?**

Not yet, because a clean build is only the first of five testing and build checks. The mcp-builder skill's Node/TypeScript MCP server checklist, in the anthropics/skills repository, also requires that dist/index.js has been created and is executable, that all imports resolve correctly, and that sample tool calls behave as expected. The server must also run when started with the help flag. The two commands the checklist names are:

```bash
npm run build
node dist/index.js --help
```

These checks belong to the guide for v1 of the TypeScript SDK (`@modelcontextprotocol/sdk`), which is only for projects that already depend on v1.